**Q: Am I right that the Definition of Done in the /sprint-planning template asks for product sign-off, and not just engineering checks?**

Yes. In the `/sprint-planning` skill from Anthropic's product-management plugin (anthropics/knowledge-work-plugins), the Definition of Done, a checklist of conditions for calling work finished, has four items, and product sign-off is the last of them:

```markdown
### Definition of Done
- [ ] Code reviewed and merged
- [ ] Tests passing
- [ ] Documentation updated (if applicable)
- [ ] Product sign-off
```

The other three cover code being reviewed and merged, tests passing and documentation being updated. Only the documentation item carries a condition, since it is marked "if applicable".